**Worked example: a new onboarding space with the Valuecase App**

Suppose an account manager has a new client to onboard and uses the Valuecase App from the Claude marketplace. The app's Valuecase MCP links Claude to the manager's Valuecase workspace. Its listing says that users can spin up personalised spaces from templates, set custom properties, and filter their Spaces, all without switching tools. A space here means an onboarding space or a digital sales room.

The listing gives tool names only, so the stages below group them by what the names indicate.

1. **Start from a template.** The manager asks Claude to look at a template and its properties. The template and property tools are `get_template`, `get_template_space_properties`, and `list_space_properties`.

2. **Build the space.** The manager then asks for the space itself and for some structure inside it. The matching names are `create_space`, `create_page`, and `create_block`.

3. **Add a person.** The client's contact needs a place in the space, which points to `add_space_stakeholder`.

4. **Work on the content.** The manager wants to add some text, revise some, and remove the rest. For content editing the app lists `add_or_edit_content_items`, `edit_content_item`, and `delete_content_items`. It also lists `insert_asset_library_item` and `get_content_editing_guide`.

5. **Archive when finished.** If the manager later wants the space archived, the app has `archive_space`.

At each stage the manager makes the request in the conversation with Claude.